Knowing that the last page has been reached depends on which endpoint of Anthropic's Compliance API is being read. For most paginated endpoints, whether they use cursors or page tokens, the response field to check is `has_more`. Code listing local or remote session data will not find that field, because the session endpoints do not return it. The walk there is finished when the value of `next_page` is `null`.